**One of the teammates in my Claude Code agent team just went quiet halfway through its work. What now?**

Teammates in an agent team (an experimental Claude Code feature) may stop after they hit errors, so start by reading what the teammate printed. In in-process mode, the default, select the teammate in the agent panel below the prompt input and press Enter. In split-pane mode, switch to that teammate's pane. Once you know what went wrong, you have two options. You can give the teammate additional instructions directly, without going through the lead session, or you can spawn a replacement teammate to continue the work it left unfinished.